**A cached token fails while the customer is still connected**

An in-memory cache that holds a customer's old access token can produce failures even though their link to your app is intact. Under the linked billing beta on Claude Platform, each refresh revokes the token that came before it, and the Claude API may describe that token as "revoked" in `error.message`. The word alone says nothing certain about the connection having ended. Update the cache and resend with the newest access token to get past this 401 `authentication_error`.